One built-in tool at a time can be switched on or off in Claude Managed Agents, by name. For a general-purpose or open-ended job, both web tools stay off, which takes one small dict for `web_fetch` and another for `web_search`, each with `enabled` set to `False` in Python. Those dicts go in the `configs` list of the `agent_toolset_20260401` entry in the agent's `tools`:

```python
"configs": [
    {"name": "web_fetch", "enabled": False},
    {"name": "web_search", "enabled": False},
],
```